**`config={"type": "self_hosted"}`**

The config type `self_hosted` marks a Claude Managed Agents environment (beta) as a work queue that a worker on your infrastructure serves. With the Python SDK, pass it when creating the environment, and read the `id` from the returned object:

```python
client = anthropic.Anthropic()

environment = client.beta.environments.create(
    name="self-hosted", config={"type": "self_hosted"}
)
print(environment.id)
```

The Claude Console offers the equivalent. Open the Environments page at `platform.claude.com/environments`, click **Create environment**, and pick **Self-hosted** under **Hosting**.